Ingrid runs operations at a landscape design studio on a Claude Team plan. She is tired of adding each new hire by hand and wants the company's Identity Provider (IdP) to decide who gets into Claude.

Claude offers two automated provisioning modes, and the plan determines which one she can use. Just-in-time (JIT) provisioning, which adds users assigned to the Anthropic IdP app when they first log in, is available for Team plans, Enterprise plans and Claude Console organizations. SCIM directory sync, which adds and removes users without waiting for a login, is limited to Enterprise plans and to Console organizations that have their own parent organization or are joined to an Enterprise parent organization.

Ingrid's studio therefore chooses JIT. SCIM is not available on a Team plan, and a Console organization joined to the Team plan's parent organization could not use it either.